However many threads a dynamic workflow run opens, none of them uses up the 25-child-thread limit of a Claude Managed Agents (beta) session. In reporting, they behave like any other child thread. Their thread webhooks are sent, and their creation and status changes show up on the primary thread as `session.thread_created` and `session.thread_status_*` events, although their message events don't. To decide whether a status event concerns a run thread or the primary thread itself, read `session_thread_id`.